**Planning launch day for our Claude API app. How much time should I leave between accepting the BAA and expecting HIPAA controls to be active?**

Leave up to an hour. In the Claude Console's self-serve flow, an authorized legal representative accepts Anthropic's standard Business Associate Agreement (BAA), and the HIPAA readiness controls can then take up to an hour to apply to the organization. Waiting for them to apply is the final step of the setup, so don't treat acceptance as the moment when the controls take effect.

Before you send protected health information (PHI) through any feature, also check that the feature is covered. Your signed BAA is the official source of truth for that, and a request that succeeds isn't proof of coverage.